**Q: I only know a colleague's email address, not their Asana ID. I think the API lets me look a user up by email. Is that right?**

Yes. The asana-api skill's endpoint reference in anthropics/claude-tag-plugins notes that in the Asana REST API, `GET /users/{user_gid}` returns one user and that `user_gid` may be `me` or an email address. Two related calls help with users. `GET /users/me` returns the authenticated user, and adding `opt_fields=name,email,workspaces.name` also returns the workspaces that user belongs to. `GET /users` lists the users in a workspace. Its `workspace` parameter is required, and it also accepts `opt_fields`, the parameter that requests extra fields.